**Why cleared reminders stay in `messages`**

Deleting or rewording an old one-turn reminder invalidates the thinking that came after it on Claude models with preserved thinking. An application therefore keeps sending each reminder, including those Claude no longer reads, with an exception only for content that has to be removed. The Claude API handles the hiding itself: once another user message arrives, even one made up entirely of `tool_result` blocks, the reminder is cleared. That behavior comes from setting `clear_at` to `"next_user_message"` on a system message, under the beta header `mid-conversation-system-clear-at-2026-08-21`.